Weekly status requests to outside law firms are drafted by the `/oc-status` skill in Anthropic's litigation-legal plugin (claude-for-legal repository), and that skill draws on a list of firms captured at setup. The list covers each firm, its lead partners, matter type, rate posture and the status of its engagement letter, and the user is asked to share outside counsel guidelines as a seed document for Claude to read. This information is called the outside counsel bench, and it is collected in the in-house Landscape pillar of the `/cold-start-interview` skill.